# Walkthrough: why no prompt appeared before Claude Tag created a ticket

**What happened.** Marco asked Claude Tag in a Slack channel to file a ticket for a bug. His ticketing service was a personal connector, one added to his own claude.ai account, and he had set its ticket-creation tool to **Needs approval**. He answered Claude's permission prompt with **Allow with review**, which holds every result for approval before it posts. Claude created the ticket without a further prompt and showed him the result. On reading it, Marco decided he didn't want the ticket after all.

**Why Claude didn't ask.** In a channel thread, Claude uses a tool that the member set to **Needs approval** without asking when the tool helps with the request. Marco had asked for the ticket. Auto mode stops actions that look risky or uninvited, such as creating a ticket nobody requested. Auto mode in Cowork handles this setting the same way.

**Why review couldn't reverse it.** Reviewing a result doesn't undo what Claude already did. The ticket existed by the time Marco saw the held result.

**What he could do during a task.** To stop a task that's using his connectors, Marco selects **Stop** under the thread message where Claude says it's going to use them. Only he sees that button.

**What changes the behavior for next time.** An Owner can set the ticket-creation tool to **Always ask** in **Organization settings > Connectors** at `claude.ai/admin-settings/connectors`. Claude then asks before each use of the tool. The Owner should expect a wider effect than Slack, because the setting applies wherever members use that connector in Claude.